# Design note: stop handling for an agent built on Claude Fable 5.2

**Context.** Our agent uses the TypeScript SDK with `claude-fable-5-2`. It runs interactively on the Claude API, and we also plan batch jobs and deployments on cloud platforms. After each call, the loop branches on `stop_reason`, the response field that explains why the model stopped generating.

**Continuing the loop.** On `tool_use`, Claude is asking for a tool call, so the agent executes the tool and continues. On `pause_turn`, a value seen in agentic flows, the model has paused and the agent resumes it.

**Handling refusals.** Interactive requests carry the beta server-side `fallbacks` parameter through `client.beta.messages.create`, with `fallbacks: [{ model: "claude-opus-4-8" }]` and `betas: ["server-side-fallback-2026-07-01"]`. After a policy decline, the API re-runs the request on the fallback model in the same call. If the final response still has `stop_reason: "refusal"`, every model in the chain refused, and our agent ends the task and reports it.

**Batch jobs.** The request builder omits `fallbacks` for the Batches API, which rejects that parameter.

**Other platforms.** The server-side parameter is unavailable on Amazon Bedrock, Vertex AI and Microsoft Foundry. It is also not listed in Anthropic's docs for Claude Platform on AWS. Deployments to any of those four leave the parameter off and register the client-side `betaRefusalFallbackMiddleware` on the SDK client.

**Consequence.** Fallback setup lives in the code that constructs clients and requests, because it varies with the platform and with whether the request is batched.